Anthropic's cybersecurity partnerships around Claude Opus rest on a reason it stated in its May 21, 2026 article: the fastest path to adoption looks different for every team. Some security teams may use Claude directly, others through a platform they already run, and others through a services partner who knows their environment. Anthropic also argued that AI is changing how quickly vulnerabilities are found and exploited, and that the clearest response is for security teams to put highly capable models to work on their own defenses.